One team maintains two Claude-powered tools for a city marathon. The first answers runners' questions from a long race handbook and only needs lower costs. For the second, a volunteer-scheduling tool, the developer wants to decide exactly which piece of the request is stored for reuse.

Both needs are covered by prompt caching in the Claude API, in different forms. The handbook bot should use the recommended automatic form, `cache_control={"type": "ephemeral"}` as a top-level argument of `client.messages.create`. It caches the last cacheable block and spares the team from annotating blocks one by one. Manual caching is the choice when fine-grained control over specific content blocks is needed, as in the scheduling tool. There, in the Python SDK, the marker goes on the chosen block:

```python
response = client.messages.create(
    model="claude-opus-5-6",
    max_tokens=16000,
    system=[{"type": "text", "text": volunteer_rules,
             "cache_control": {"type": "ephemeral"}}],
    messages=[{"role": "user", "content": "Who staffs the first water station?"}],
)
```